**`enable_file_checkpointing` in the Python Agent SDK**

`enable_file_checkpointing` is a boolean field of `ClaudeAgentOptions`, the configuration dataclass of the Claude Agent SDK for Python. Setting it to `True` enables file change tracking for rewinding, the feature called file checkpointing. The default is `False`, so an application has to turn it on explicitly.

```python
from claude_agent_sdk import ClaudeAgentOptions

options = ClaudeAgentOptions(enable_file_checkpointing=True)
```